When two Model Context Protocol (MCP) peers negotiate a protocol revision, that revision can also settle exactly how an extension behaves between them. This works because each published extension revision is tied to a core protocol revision and is never edited afterward; `specification/stable/<name>/2026-07-28/` is an example of such a directory. Pending edits wait in `draft/` and have no effect until the next new core revision. These guarantees describe extensions at the Stable stage.